**An archived federation issuer vanished from my list. Was it deleted?**

*We archived an old issuer last week, and now it's missing when I call the Claude API to list federation issuers. Is it gone?*

Its absence is just the default filter. The beta List Federation Issuers endpoint, `GET /v1/organizations/federation_issuers`, excludes archived issuers unless you ask for them. The optional boolean query parameter `include_archived` defaults to false, so set it to true:

```bash
curl "https://api.anthropic.com/v1/organizations/federation_issuers?include_archived=true" \
    -H 'anthropic-version: 2026-10-21' \
    -H "Authorization: Bearer $ANTHROPIC_API_KEY"
```

The value in `$ANTHROPIC_API_KEY` must be an OAuth access token with the `org:admin` scope, because this endpoint does not accept Admin API keys. With the flag set, archived issuers are included in the results.